**Q: My Python Agent SDK app mirrors transcripts to an external backend, but entries seem to arrive in chunks, about once per turn. Can they be written sooner?**

Yes, and what you are seeing is the default. `ClaudeAgentOptions.session_store_flush` decides when mirrored transcript entries are flushed to `session_store`, the option that mirrors session transcripts to an external backend. It accepts two values:

- `"batched"`, the default, flushes once per turn or when the buffer fills.
- `"eager"` triggers a background flush after every frame.

Set `session_store_flush="eager"` for the more frequent writes. The option is ignored when `session_store` is `None`, so it only takes effect when a store is configured.